One aggregated row per entity for a whole period, such as a month of connector usage, is what the Claude API calls rollup mode. A Claude Enterprise organization with a `read:analytics` key gets it from the beta Get Connector Usage endpoint by giving the first day of the range, which is included, as a UTC YYYY-MM-DD date on or after 2026-01-01, and leaving out `date`. The parameter that does this is `starting_date`:

```
GET /v1/organizations/analytics/connectors?starting_date=2026-03-01&ending_date=2026-04-01
```